A mentor preparing an onboarding talk for first-time Model Context Protocol (MCP) contributors has made a slide with two equal routes for proposing a change: write it in an issue, or commit a file. She isn't sure which to recommend.

SEP-1850, the MCP process proposal created 2025-11-20, made the file-based workflow the primary method for SEPs, MCP's proposals. Its reasoning was that two overlapping canonical processes risked diverging and confused contributors. Settling on one lowers cognitive overhead for newcomers, keeps the body of SEPs consistent and simplifies maintenance for sponsors, the Core Maintainers or Maintainers who champion proposals through review.

She cuts the slide to one route: a markdown file in `seps/`, submitted by pull request, with an issue as an optional place for early discussion. She notes that SEP-1850 is Final and reflects the design as accepted.